**Porting Claude API federation code between languages**

A team that rewrites a federated service in another language has to find the setting that feeds the identity token into the Anthropic SDK's Workload Identity Federation credentials, because its name changes. Go code uses `option.WithFederationTokenProvider()`, and Rust code uses `.identity_token()`. Java calls it `IdentityTokenConfig`. C# spells it `IdentityTokenProvider`, while TypeScript has `identityTokenProvider` with a lowercase first letter. PHP shortens it to `identityProvider`. In Python, the same option is `identity_token_provider`.